Retries in an API reseller's gateway go through a fallback path, and a chess-coaching startup that buys access reports that `claude-opus-5-6` sometimes seems to lose its earlier analysis mid-chat. The logs show that the fallback path omits the customer label.

The label is a `passthrough` user profile ID, the kind the Claude API uses for a company that buys API access from you. When a conversation switches between that ID and any other ID, or no ID, the API can drop earlier thinking blocks (the model's prior reasoning), as it does with blocks from another account. The model then answers without that reasoning.

Every request in the conversation should carry the same ID, set in one shared place so that retries include it:

```python
message = client.messages.create(
    model="claude-opus-5-6",
    max_tokens=1024,
    messages=messages,
    user_profile_id=profile_id,
)
```

The Python SDK adds the `anthropic-user-profile-id` header from `user_profile_id`.